Putting the Claude API model-list call directly inside `await foreach` is a common C# compile error with the Anthropic C# SDK. The loop expects something async-enumerable and receives a task that has not been awaited yet. Awaiting the call into a variable and running a plain `foreach` over that page's `Items` solves it. The return type behind the failure is `Task<ModelListPage>`, which `client.Models.List()` produces.

```csharp
// Fails:
// await foreach (var m in client.Models.List()) { }

// Works, for one page:
var page = await client.Models.List();
foreach (var m in page.Items) { Console.WriteLine(m); }
```